**Claude called the wait tool and nothing happened. Isn't that one handled on Anthropic's side?**

Answering it is your job. With async tools on the Claude Messages API, where a slow call is first answered with `status: "running"` and finished later, the wait tool is something your application declares in `tools` and also answers. A supported model such as Claude Fable 5.1 calls it when it has nothing else to do or say until a result arrives. The API keeps no connection open during that wait and measures no timeout, so the waiting takes place in your code. The slow call stays running until you send its outcome in a later message.